A crypto-portfolio tracker in Python lets Claude place trades. When the user taps "cancel", the developer wants the whole session to halt before the trade function executes. The first attempt answered the call from the loop with `runner.append_messages(message, tool_results)`, and the trade went through.

That is how the Python SDK tool runner (beta) for the Claude API behaves: appending messages does not stop the function. Leaving the loop does stop it, but the call stays pending, so close the runner first:

```python
# inside the runner loop, once the user has cancelled
runner.close()
break
```

The order matters: `runner.close()` comes before `break`. If the conversation should carry on after a refusal, put the check inside the tool's function and return a "user declined" result, or write a manual loop, which is recommended for human approval.